Thinking comes before writing when the Claude Cookbook's Python notebook generates synthetic test data for a prompt template. Claude is told to work out what the template is for and what its author wants, and then to picture a typical, realistic value for every variable, meaning every double-brace placeholder. Only after that is it to output the test case. The prompt places this two-step analysis inside `<planning>` tags, and the second step begins as follows:

```
2. For each variable in <variables>, carefully consider what a paradigmatic, realistic example of that variable would look like.
```